**What `strict: true` fixes in tool calls**

Setting `strict: true` on a tool turns on strict mode in Claude API tool use, and it can be applied when the tool's schema falls within the supported JSON Schema subset. It addresses two symptoms. One is a call with wrong parameter types, likely caused by an ambiguous schema; `input_examples` are an alternative fix there. The other is a parameter that does not exist in the schema, likely caused by model over-generation without strict mode.